Fast mode and the Batch API move Claude pricing in opposite directions, and one request cannot use both. Fast mode charges a premium and returns up to 2.5x higher output tokens per second. The Batch API processes requests asynchronously and takes 50 percent off input and output tokens. Since fast mode is not available with the Batch API, a workload that turns it on gives up the batch discount. Fast mode prices are listed for Claude Fable 5.2, Mythos 5.2, Opus 5.6, Opus 5.5 and Opus 5 (research preview on Opus 5), and platform availability varies by model.